**Q: I assumed the Claude Academy Vertex AI course was just lessons with one test at the very end. Is that right?**

Not quite. "Claude with Google Cloud's Vertex AI" on Claude Academy has 9 quizzes in total. Each of its eight topic modules closes with its own quiz: accessing Claude with the API, prompt evaluation, prompt engineering techniques, tool use with Claude, Retrieval Augmented Generation, features of Claude, Model Context Protocol, and agents and workflows. The ninth is the final assessment quiz, which comes after all eight topic modules. The course outline also lists a completion badge at the end, after the final assessment.